# Oral exam: how MCP tunnel setup proves its identity

*An examiner questions a platform engineer about MCP tunnels on Claude Platform, a research preview.*

**Examiner:** What calls the Tunnels API during installation, and with what credential?

**Candidate:** The setup component, which is a Job on Helm and the `setup` service on Compose. It exchanges an OIDC JWT through our federation rule.

**Examiner:** The exchange is refused. What do you examine?

**Candidate:** Subject, audience, issuer, JWKS and lifetime. Those are the failure modes of any Workload Identity Federation exchange, and they carry over unchanged.

**Examiner:** Your rule's audience reads `https://api.anthropic.com` and the chart is at its defaults. Will they agree?

**Candidate:** No. The chart's default is `api.anthropic.com`, without a scheme. I'd set `api.wif.audience` to the value in the rule.

**Examiner:** Now the exchange works, yet the Tunnels API returns `403`.

**Candidate:** Then I look at two things. The rule's scope may lack `workspace:manage_tunnels`, or the rule's service account may not be a member of the tunnel's workspace. I set the scope and add the account to the workspace.

**Examiner:** You've fixed the cause on Helm. Can you install again at once?

**Candidate:** Not yet. Setup runs as a pre-install hook Job, which stays behind after a failure so that I can read it. Helm doesn't manage hook resources, so I delete the Job myself before retrying:

```bash
kubectl logs job/mcp-tunnel-setup -n mcp-tunnel
helm uninstall mcp-tunnel -n mcp-tunnel
kubectl -n mcp-tunnel delete job mcp-tunnel-setup
```